**Tagging @claude without building a workflow**

Someone who only wants to mention @claude in a GitHub issue or pull request, with that behavior working out of the box, is not the intended user of the Claude Code Base Action. The base action's own README redirects that case elsewhere, since the base action is meant for building custom workflows on Claude Code. The tool it recommends for @claude tagging is the Claude Code action and GitHub app, found at `anthropics/claude-code-action`.